**When paying for your own requests isn't allowed**

Some organizations that pass Claude API access on to customers can't pay for model requests themselves, because Anthropic has limited them to billing customers. Each model request has to be charged to a linked user profile (a customer's record) with Linked billing, a Claude Platform OAuth feature in beta. Claude Managed Agents, Message Batches, and anything else that can't bill a customer are unavailable to them. A model request that bills no user profile is refused with `linked_billing_required`.